Real-time audio, video or transcript data from Zoom falls outside WebSocket event notifications, which report meeting events and user events. Within the partner-built Zoom plugin for Claude, the `setup-zoom-websockets` skill handles those notifications and says to switch skills when the media data itself is required. The skill it names for that case is `rtms`, which corresponds to Zoom's Realtime Media Streams.